Most idles are not a finish line for a client tracking dynamic workflow runs in Claude Managed Agents (beta). The session may have reached its budget (`budget_reached`), the agent may have given up on an error (`retries_exhausted`), or a paused run may still be open. The TypeScript loop below waits through all of these and exits only with zero open runs plus an `end_turn` stop reason on `session.status_idle`:

```typescript
case "session.status_idle":
  if (openRuns.size === 0 && event.stop_reason.type === "end_turn") break loop;
  // write handling for budget_reached and retries_exhausted here
  break;
```

Here `openRuns` is the set of unfinished run IDs and `loop` labels the `for await` over the stream.